To show the current model, the working folder and the context window percentage at the bottom of Claude Code, capture stdin into a variable and pull three fields out of the JSON. Guard a null percentage with `// 0`, and trim the directory path to its folder name with `${DIR##*/}`. The parsing is done by `jq`, a command-line JSON tool that might not be installed yet. Together these steps form a Bash status line script:

```bash
#!/bin/bash
input=$(cat)
MODEL=$(echo "$input" | jq -r '.model.display_name')
DIR=$(echo "$input" | jq -r '.workspace.current_dir')
PCT=$(echo "$input" | jq -r '.context_window.used_percentage // 0' | cut -d. -f1)
echo "[$MODEL] ${DIR##*/} | ${PCT}% context"
```